**Q: Claude's Batch API has a 24-hour SLA, so I can use it for a customer report that's due tomorrow morning, correct?**

No. The 24-hour window is an expiry, not an SLA (a service-level agreement that promises delivery by a set time). Batches usually complete well inside the window, but you shouldn't build a deadline on that. A customer report with a due time belongs on the synchronous path, such as `client.messages.create` in the Anthropic Python SDK, and so does anything else that is user-facing or deadline-bound.

The Batch API is meant for work that isn't time-sensitive, such as nightly evals or data exploration. For those jobs you accept asynchronous delivery in exchange for 50% off every token, and prompt caching still applies within the batch, so the two discounts stack.